Travis Bryant of Anthropic says that none of the prompts in his Claude Cowork account-scoring project were technical. His pattern was to tell Claude what dimensions to score on, run a test territory, check the output, adjust the weights, and run the next territory. He phrased weight changes in plain English, as in his example: "I think D4 is probably weighted a little heavy; bring it down a bit".